**Expo connector on the Claude marketplace: names of the build tools?**

The Expo connector lists these build tools:

- `build_run`
- `build_cancel`
- `build_info`
- `build_list`
- `build_logs`
- `build_submit`

All of them share the `build_` prefix. They accompany the connector's builds and submissions feature, which starts, cancels and inspects cloud builds, reads build logs, and submits apps to the App Store and Google Play. Store submission requires an Apple or Google developer account connected on expo.dev.